**Why two logged thinking-signature errors differ in length**

Logs from a Claude Opus 5.6 integration can show one 400 ending right after the `"drop_block"` suggestion and another running a sentence or two longer. The longer text has two possible sources. If the request omitted the beta header, the Claude API adds a sentence telling which header that is. It may also add a sentence identifying the first changed message, though that one isn't guaranteed. Both variants are the same error: the history-editing check's "The block is bound to a different conversation" 400, raised when the system prompt, tools or an earlier message changed.